Four common kinds of interactive HTML explorer each have a ready template: visual design decisions use design-playground, data and query building uses data-explorer, learning and exploration uses concept-map, and document review uses document-critique. All four templates are included in the playground skill, which belongs to the Playground plugin in Anthropic's claude-plugins-official repository.